**What `reply_mode: null` does where no mode is stored**

`reply_mode: null` is a no-op for two targets in the Claude Tag API (beta, Claude Enterprise organizations only): a Slack workspace, and a channel that stores no reply mode. The reply mode is the setting for how Claude takes part in a channel. For either target, this value makes no change:

```json
{"settings": {"reply_mode": null}}
```

The outcome differs for a channel that does store a mode, where `null` returns `400`.